Aisha administers laptops for a software consultancy whose developers work from home in five cities. She cannot touch their MacBooks, and she does not want to book a screen-sharing call with each person to install the Claude app. The company already pushes its other apps through Kandji.

Claude Desktop for macOS can be delivered the same way. Kandji is a mobile device management (MDM) solution, a tool that installs software on managed computers, and administrators on Team or Enterprise plans can deploy Claude Desktop through one. The procedure has two steps:

1. Upload the Claude Desktop PKG, the standard macOS installer package, to the MDM solution.
2. Deploy it to the target machines.

Jamf and Microsoft Intune follow the same two steps. The Universal build works on both Intel and Apple Silicon Macs.